A touring band's logistics helper checks the forecast for upcoming outdoor shows. The Rust code picks out the first weather lookup in Claude's reply and answers only that one, so any further lookups in the same reply go unanswered.

The Anthropic Rust SDK (beta) exposes all of a reply's tool calls through `tool_uses()`. Mapping over them and collecting produces one result for each call:

```rust
let results = reply
    .tool_uses()
    .map(|call| {
        let GetWeather { city } = call.parse_input()?;
        Ok(call.result(format!("It's sunny in {city}")))
    })
    .collect::<anthropic::Result<Vec<_>>>()?;
```

`GetWeather` is the tool's input type, a struct with `city: String` that derives `serde::Deserialize` and `schemars::JsonSchema`. `parse_input()` turns a call's input into that struct, and `call.result(...)` builds the answer, with a fixed sentence standing in here for a real forecast. The collected list goes back after the reply itself, via `.add_message(reply).add_message(MessageParam::user(results))`.